The `initial_context` field is part of `intervention_metadata.json`, a file that the clinical-trial-protocol-skill from Anthropic's life-sciences repository stores in its `waypoints/` directory. When initializing the intervention in Step 0, a user can provide substantial documentation, technical specifications or research data about the device or drug. The skill preserves that material under `initial_context`, and later steps reference it for more informed protocol development. The skill calls this feature "Rich Initial Context Support".